A volunteer building an event page for a neighborhood association shared it for comments yesterday and is back in her conversation with Claude, wondering what people said. With the dot. plugin from the Claude marketplace, she can simply ask. The dot. listing says a user can have Claude check feedback or list projects without leaving the conversation, in addition to creating a shareable review link on which reviewers leave pinned comments. The plugin provides three tools:

- `create_review_link`
- `list_projects`
- `get_feedback`

These match the three requests she can make: asking for a review link, asking Claude to list her projects, and asking Claude to check her feedback. To read the comments on the event page, she asks Claude to check her feedback in the same conversation.